Sofia handles tooling for a media group whose radio and print divisions use Claude under separate organizations. The radio director wants figures on claude.ai chats for that division alone. Sofia's old notes hold one identifier starting with `org_` and another that is a UUID, and she is unsure which form to use.

Either form works. On `GET /v1/compliance/apps/chats`, one of the Claude API's compliance endpoints, the `organization_ids[]` query parameter filters chats by organization and accepts `org_...` IDs as well as organization UUIDs. To confirm which ID belongs to the radio division, she enumerates them with `GET /v1/compliance/organizations`.

```http
GET /v1/compliance/organizations
GET /v1/compliance/apps/chats?organization_ids[]=<organization_id>
```

The parameter is an array of strings, so Sofia can also pass the IDs of both divisions when she wants a combined list.